**Linking libvideosdk.so in CMake**

Two CMake lines link the Zoom Video SDK's shared library, `libvideosdk.so`, into a Linux project. One names the directory that holds the library, and the other adds `videosdk` to the target:

```cmake
link_directories(${CMAKE_SOURCE_DIR}/lib/zoom_video_sdk)
target_link_libraries(${PROJECT_NAME} videosdk)
```

The partner-built Zoom plugin for Claude gives these lines in its "Common Build Errors" guide. It identifies the failure to link that library as the cause of the linker error "undefined reference to `CreateZoomVideoSDKObj'".